# Briefing for a new teammate: where Claude's thinking runs and when it is on

Welcome to the team. Here is the background on thinking, the Claude feature configured with the `thinking` field of a Messages API request.

**Availability.** Thinking is stable on the Claude API, Amazon Bedrock, Amazon Bedrock (bedrock-runtime), Claude Platform on AWS, Microsoft Foundry, and Claude Models on Google Cloud in both its Anthropic managed and Google managed forms. It is eligible for ZDR (zero data retention), with restrictions that apply to Covered Models.

**Defaults.** A request without `thinking` behaves differently from model to model. Six models stay off: Claude Opus 4.8, Opus 4.7, Opus 4.6, Sonnet 4.6, Opus 4.5, and Haiku 4.5. Adaptive thinking applies by default on Claude Fable 5.2, Fable 5.1, Fable 5, Mythos 5.2, Mythos 5.1, Mythos 5, Mythos Preview, Opus 5.6, Opus 5.5, Opus 5, Sonnet 5.6, Sonnet 5.5, Sonnet 5, and Haiku 5.5.

**The setting we send.** Adaptive thinking leaves it to Claude to determine whether to think and how much:

```json
{"thinking": {"type": "adaptive"}}
```

Its effect depends on the model:

- On Opus 4.8, Opus 4.7, Opus 4.6, and Sonnet 4.6, it turns thinking on.
- On the fourteen models that think by default, it matches omitting the field, for caching as well as behavior.
- On Opus 4.5 and Haiku 4.5, it returns a 400 error, so our shared configuration must not send it to those two.